Priya wrote a detailed plan for a rate limiter in `SPEC.md` and had Claude Code implement it. Before merging, she wants to know whether all of the plan got built. A general bug hunt would answer a different question.

In Claude Code, the way to check work against a plan is to write the review prompt yourself and hand it to a subagent, a separate Claude worker that handles a task outside the main conversation. Priya types:

```text
use a subagent to review the rate limiter diff against SPEC.md, check every requirement is implemented and the listed edge cases have tests, report gaps that affect correctness and skip style
```

The prompt names the diff and the plan to compare it with. It asks for two checks, that each requirement is implemented and that each listed edge case has a test, and it limits the report to gaps that affect correctness. The `skip style` ending should stay in.